Automatic worktree cleanup in Claude Code applies when you exit an interactive session and the worktree, a separate working directory on its own branch that Claude created with git, is clean. Claude then removes both the worktree and its branch without asking. Two cases are exceptions. If you named the session, Claude asks before removing the worktree. Claude also asks first if you resumed the session in an existing worktree on Claude Code v2.1.359 or later.